Engineers on Farid's team skim his monthly write-ups and miss which numbers are behind goal. He wants one compact view that shows it at a glance.

The Metric Scorecard serves that purpose. It is one part of the review produced by the metrics-review skill in the Product Management plugin, which Anthropic publishes in the GitHub repository anthropics/knowledge-work-plugins. The scorecard is a table meant for quick scanning, with six columns: Metric, Current, Previous, Change, Target and Status. The skill gives this template:

```
| Metric | Current | Previous | Change | Target | Status |
|---|---|---|---|---|---|
| [Metric] | [Value] | [Value] | [+/- %] | [Target] | [On track / At risk / Miss] |
```

Change is written as a plus or minus percentage. Status takes one of three values: On track, At risk or Miss. Farid's engineers can read down the last column to find the metrics that need attention.